The application process of theme-factory, a skill in Anthropic's anthropics/skills repository, begins after a preferred theme is selected. Claude is instructed to read the corresponding theme file from the `themes/` directory and to apply the specified colors and fonts consistently throughout the deck. It is also told to ensure proper contrast and readability and to maintain the theme's visual identity across all slides.